**First time using async tools on the Claude API. What does the block with the finished output look like? Does it need a new ID or a status?**

It needs neither. The delayed output is called a late result: a `tool_result` block in your next `user` message that reuses the `tool_use_id` of the call you earlier answered with `"status": "running"`.

```json
{"type": "tool_result", "tool_use_id": "toolu_01", "content": "227 passed, 1 failed: test_login"}
```

This one is the final result, and a final result doesn't need a `status`. After it, send nothing more for that call, and drop any output that your job produces later. Handle the content as untrusted, too. A late result is tool output, and that remains true when it repeats the job ID.